# The Apollo Plugin for Claude Code and Cowork: An Overview

The Apollo plugin connects Claude Code and Cowork to Apollo.io so that a user can prospect, enrich leads and load outreach sequences. It is listed in the `partner-built` folder of the `anthropics/knowledge-work-plugins` repository on GitHub. Two parties are credited for it: Apollo.io made the MCP server, and Anthropic made the plugin specification. The plugin is released under the MIT license.

**What powers it.** The plugin runs on the Apollo MCP Server (MCP stands for Model Context Protocol). Installing the plugin configures that server automatically. Nobody has to set up a server by hand or edit a config file; the user's part is to install the plugin and authenticate with an Apollo account.

**What it contains.** Three skills ship with the plugin, and each chains multiple Apollo APIs into a complete workflow:

- `/apollo:enrich-lead`
- `/apollo:prospect`
- `/apollo:sequence-load`

**What it consumes.** Some operations use up Apollo credits. People enrichment, which fills in the details about a person, costs 1 credit per person, and all three skills rely on it. Bulk enrichment, which does this for a batch of people, is used by `/apollo:prospect` and `/apollo:sequence-load` and consumes 1 credit for each person in the batch. According to the plugin's README, the plugin "will always warn you before consuming credits."